**Getting notified about a remote turn while Claude Desktop is disconnected**

A user who starts long work in a Claude Desktop SSH remote session and then closes the app may still want to know when Claude stops at a permission prompt, finishes responding, or fails with an API error. The Claude Code engine, which runs on the SSH host, can send these alerts by running commands there, whether or not Claude Desktop is connected. Those commands are called hooks.